Context editing is supported in beta, through the Messages API, on seven platforms:

- Claude API
- Amazon Bedrock
- Amazon Bedrock (bedrock-runtime)
- Claude Platform on AWS
- Claude Models on Google Cloud (Anthropic managed)
- Claude Models on Google Cloud (Google managed)
- Microsoft Foundry

The feature selectively clears content, namely tool results and thinking blocks, from conversation history as it grows. All models are covered, and the required beta header is `context-management-2025-06-27`.